# Timeline: what members see after a plugin's first API uploads

This example follows an unpinned, organization-owned plugin in a Claude Enterprise organization with content scanning turned on. Nobody has set a default installation setting on the plugin's marketplace.

**Step 1: the plugin is created** with `POST /v1/organizations/plugins`. It has no installation settings of its own and inherits the marketplace's `default_installation_preference`. With no default set, the value is `not_available` and the plugin is hidden.

**Step 2: the scan finishes with `pass`.** The upload never waited for the scan, which ran in the background; the team learned the result by reading the version. Members still see nothing. A `pass` or `warn` only means the scan does not withhold the plugin, and the installation settings must also make it available.

**Step 3: the team gives the plugin an organization-wide setting** of `auto_install`. The plugin is now installed for members.

**Step 4: an administrator saves a version in claude.ai.** In this example it waits for its scan: it is stored, and the served version does not change.

**Step 5: the pipeline uploads a new build** with `POST /v1/organizations/plugins/{plugin_id}/versions`, and it becomes the served version at once. Members lose the plugin until that version's `content_scan` reads `completed` with `pass` or `warn`. The upload also cancels the wait from step 4, so the administrator's version is served only if someone chooses it.

**Step 6: the new build's scan completes with `fail`.** Members remain without the plugin, and the build from step 1 is not served in its place. The same holds while a served version's scan is `processing`, when its assessment is `unknown`, or when it is `errored` for a `reason` other than `scan_unavailable`.